**Three outputs of `/demand-draft` compared**

The `/demand-draft` skill in the litigation-legal plugin of Anthropic's claude-for-legal repository produces a chat preview, a letter file and a checklist. They differ in audience and in what is attached to them.

| | Chat draft or internal preview | Letter | Post-send checklist |
|---|---|---|---|
| Location | The conversation | `demand-letters/[slug]/draft-v[N].docx` | `demand-letters/[slug]/checklist.md` |
| Audience | Reviewer | Counterparty, once sent | Internal |
| Send-gate note | Appended, set apart from the body | Stripped before the letter goes out | Not specified |
| Work-product header | Not specified | Must not appear in the sent version | Carried at the top |

Both files sit under `~/.claude/plugins/config/claude-for-legal/litigation-legal/`.

The letter is built with the `docx` skill. It runs from the letterhead or sender address block through the date, recipient address block, Re: line, salutation, body and closing to the signature block taken from the intake. As an external deliverable, the copy sent to the counterparty omits the `PRIVILEGED & CONFIDENTIAL — ATTORNEY WORK PRODUCT` header.

The checklist has four sections: pre-send, send mechanics, after send, and the materiality call.

The send gate is a note for the reviewer and is never letter text. It identifies the document as a draft for attorney review that must not go out unreviewed, and says a licensed attorney reviews, edits and takes professional responsibility first. It also names the stakes: "Sending it may constitute an attorney communication, create FRE 408 (or state-equivalent) implications, and start the clock on disputes, counterclaims, and statutes." The skill uses FRE 408 in connection with settlement-communication status.